# Code review: a "previous page" request for Workspaces on Claude Platform on AWS

A teammate submitted this shell call for a tool that shows Workspaces attached to a user profile. It uses the List Workspaces endpoint on Claude Platform on AWS:

```bash
curl -G https://aws-external-anthropic.$AWS_REGION.api.aws/v1/organizations/workspaces \
    --data-urlencode "user_profile_ids[]=$PROFILE_ID" \
    -d "before_id=$FIRST_ID" \
    -H 'anthropic-version: 2026-10-21' \
    --aws-sigv4 "aws:amz:$AWS_REGION:aws-external-anthropic" \
    --user "$AWS_ACCESS_KEY_ID:$AWS_SECRET_ACCESS_KEY" \
    -H "x-amz-security-token: $AWS_SESSION_TOKEN" \
    -H "anthropic-workspace-id: $ANTHROPIC_AWS_WORKSPACE_ID"
```

**Approved: authentication.** The call matches the AWS form. It targets the regional host `aws-external-anthropic.$AWS_REGION.api.aws`, signs the request with SigV4 through `--aws-sigv4`, passes the access key pair with `--user`, and sends the `x-amz-security-token` and `anthropic-workspace-id` headers.

**Blocking: the cursor.** In an unfiltered listing, `first_id` (the first ID in the response's `data` array) can be sent as `before_id` to fetch the previous page. That option disappears here, because `before_id` isn't accepted together with `user_profile_ids[]`. Filtered results have to be paged forward, taking `last_id` (the last ID in `data`) and sending it as `after_id`. Replace the cursor line with:

```bash
    -d "after_id=$LAST_ID" \
```

**Blocking: null handling.** Either `first_id` or `last_id` can be null, so the script should confirm that `$LAST_ID` holds a real ID before building the next request.

**Note: input size.** If the tool later accepts several profiles, cap them at 10, which is the maximum for `user_profile_ids[]`. Each value is a user profile ID of the form `uprof_...`, and the filter returns only Workspaces with one of those profiles attached.